**Q: New to tool use. How do I tell Claude, from Go, that my program has a function it can ask me to run?**

Describe the function as a tool and include it in the request. In the Anthropic Go SDK, an `anthropic.ToolParam` holds the `Name`, a `Description` set with `anthropic.String`, and an `InputSchema`. Wrap it in `anthropic.ToolUnionParam` through the `OfTool` pointer field, because `Tools` takes a `[]anthropic.ToolUnionParam`.

```go
toolParam := anthropic.ToolParam{
	Name:        "get_coordinates",
	Description: anthropic.String("Accepts a place as an address, then returns the latitude and longitude coordinates."),
	InputSchema: GetCoordinatesInputSchema,
}

message, err := client.Messages.New(context.TODO(), anthropic.MessageNewParams{
	Model:     anthropic.ModelClaudeOpus5_6,
	MaxTokens: 1024,
	Messages:  messages,
	Tools:     []anthropic.ToolUnionParam{{OfTool: &toolParam}},
})
```

`GetCoordinatesInputSchema` stands for your own `anthropic.ToolInputSchemaParam` value, which describes the tool's input.